**Q: How can I tell whether a failing Safety Cases call is my key's fault or our org just doesn't have the API?**

Test twice. On Claude Platform, set `ANTHROPIC_ADMIN_KEY` to your Console Admin API key and list cases with the beta Safety Cases API, here in Python:

```python
import os
import anthropic

client = anthropic.Anthropic(api_key=os.environ["ANTHROPIC_ADMIN_KEY"])
for case in client.beta.compliance.review.cases.list(limit=100):
    print(case.id, case.status.type)
```

A 200 response means that the key works, even when the list is empty. A 401, 403, or 404 means that this key can't list Safety Cases. Confirm that you sent the whole key, then create another Console Admin API key and retry. If the new key gets a 403 or 404, the API isn't available to your organization.